**Q: Fable and Mythos: is resuming a turn limited to the 5.2 releases, or do `claude-fable-5` and `claude-mythos-5` get it too?**

Both get it. Resumable Messages, the beta feature for continuing a turn across requests, supports three Fable models and three Mythos models.

For Fable, the model IDs are `claude-fable-5-2`, `claude-fable-5-1` and `claude-fable-5`. For Mythos, they are `claude-mythos-5-2`, `claude-mythos-5-1` and `claude-mythos-5`.

You can stay on `claude-fable-5` or `claude-mythos-5` and still use the feature, whose beta header is `resumption-2026-10-08`. Every request of the turn that the API serves is billed, and model pricing lists each model's rates.